Amara looks after existing clients for a staffing agency. This month she must prepare a quarterly business review (QBR) for one client, gather what clients have said about onboarding, and see which contracts are coming up again. Anthropic's knowledge-work-plugins sales plugin has three skills in its "Customers" group, one for each task.

`customer-health` runs a health check on a customer and prepares a QBR. It covers relationship, engagement, risks and value delivered.

`customer-voice` collects direct, attributed customer quotes on a topic, drawn from call transcripts and email. Amara can name onboarding as her topic.

`renewal-radar` shows upcoming renewals with their timing, risk and uplift potential.

A skill in the plugin runs when a request matches it, or when she calls it directly by name.